**What happens to a slow request during a redeploy**

At a commercial greenhouse, Claude calls an internal tool that compiles irrigation reports, and some of those calls run for a while. The developer is about to roll out a config edit and wants to know whether a report in progress is dropped the moment the old container begins shutting down.

In a Claude Enterprise MCP tunnel, the tunnel client doesn't stop abruptly. Once it is stopping, it takes no new requests, and it gives the calls that are still open up to 60 seconds to end. A report that needs another 20 seconds fits within that window, while one that needs several more minutes does not.

For a Helm install, the Helm upgrade options include a way to allow more time for open calls. On Docker Compose, a standard redeploy leaves the host taking no new requests until those calls end and the new tunnel client connects.